**Connecting an organization's users with no consent screen**

An organization may want its people connected to a remote MCP server in Claude without each of them clicking through an OAuth consent screen. A signed identity assertion can stand in for that interactive step, and the signer is either Claude or the organization's own identity provider. This option is called auto-connect, and Enterprise Managed Auth defines what the connector's authorization server needs to support for it.